**An unfamiliar `.lock` file in the home directory**

While tidying her dotfiles, a developer who uses PyCharm finds a file under `~/.claude/ide/` named after a number. She wonders what put it there.

It comes from the Claude Code JetBrains plugin's local MCP server, named `ide`. Each IDE start generates a fresh random auth token and writes it to a lock file named after the server's port:

```text
~/.claude/ide/<port>.lock
```

The Claude Code CLI must present that token in the `X-Claude-Code-Ide-Authorization` header to connect. Since the token is new at every IDE start, an old copy has no place in her saved dotfiles.

On her second machine she sets `CLAUDE_CONFIG_DIR`. There the lock file is written to `$CLAUDE_CONFIG_DIR/ide/` instead.